**Q: I'd like to summarize articles with Claude and also score them. What fields does the cookbook's summary tool use?**

The article summarization example in the April 2024 Claude Cookbook recipe on JSON extraction with tool use defines a tool named `print_summary`. Its `input_schema` has five properties:

- `author`: a string
- `topics`: an array of strings
- `summary`: a string
- `coherence`: an integer from 0 to 100, inclusive
- `persuasion`: a number from 0.0 to 1.0, inclusive

The two scores differ in both type and scale. The sample output, from code that sets the model to `claude-haiku-5-5`, shows `"coherence": 70` and `"persuasion": 0.7`. After storing the tool call's input in `json_summary`, the Python code prints it in indented form:

```python
print(json.dumps(json_summary, indent=2))
```